One support entry, reading Available for all models, is shared by every platform that offers Claude's Messages API for direct prompting. The Claude API falls under it, along with three AWS platforms and two Google Cloud platforms. A developer whose projects live in Microsoft's environment is covered by that same entry, because the remaining platform in the group of seven is Microsoft Foundry.